A freelance photographer has looked at many cars and still cannot choose. She knows her daily reality, which is long drives and a lot of gear, but she has trouble turning that into a purchase she feels sure about.

CarGurus, a car-shopping plugin for Claude, is described as a help at this stage. According to its Claude marketplace listing, the app helps users "translate real-world needs into confident car-buying decisions." The listing names two situations where this applies: when a user is comparing options, and when a user is narrowing down to a shortlist. The photographer could be doing either. She can state her needs in plain language, compare the matching vehicle listings by their photos, specifications, safety information and dealer details, and reduce them to a few candidates.